Having learned which key protects the name of the private link to a recipe database, a developer at a bakery chain goes looking for a matching setting for the tool calls and results that travel over it.

An MCP tunnel in Claude Enterprise has a simple rule here: MCP requests and responses take the encryption key coverage of whichever Claude product sends them. To learn which key applies to a recipe lookup, the developer identifies the Claude product that the bakers use and checks that product's key coverage.

The tunnel's own records follow different rules. With customer-managed encryption keys, the chain's key encrypts tunnel names and certificate authority (CA) certificates added while the key is active. Anthropic's key encrypts token names, certificate fingerprints and connector URLs.